**The overview I skimmed said Claude's memory tool qualifies for ZDR. Is that a blanket yes, or is there fine print?**

There is one condition attached. The memory tool, which lets Claude store and retrieve information across conversations in files, is eligible for zero data retention (ZDR), but restrictions apply to Covered Models. Availability and ZDR eligibility are separate matters here: the tool works with all models through the Messages API, while the ZDR status carries that exception. Before you treat a deployment as covered by ZDR, find out whether the model you call is one of the Covered Models and which restrictions apply to it.